**Where do the screenshots from a Claude computer use session end up? Does Anthropic store them?**

They're captured and stored in your own environment, not by Anthropic. Computer use is a client-side tool, meaning your application executes the actions. The same applies to mouse actions, keyboard inputs, and any files involved in the session.

Anthropic does process the screenshot images and action requests in real time as part of each API call, and the API and data retention policy governs retention for those requests.

Since your application decides where and how the data is kept, computer use is eligible for zero data retention (ZDR). Restrictions on that eligibility apply to Covered Models.